**`list_changed` notifications alongside TTL in MCP**

`list_changed` notifications, such as `notifications/tools/list_changed`, are messages a Model Context Protocol (MCP) server pushes when a feature list changes. SEP-2549 (created 2026-04-09, Final) keeps them rather than replacing them with its new time-to-live field, `ttlMs`. Notifications provide immediate invalidation, which is valuable for long-lived connections. The TTL is a complementary mechanism optimized for stateless transports and for reducing unnecessary polling. The proposal concludes that the two serve different use cases and coexist. It is preserved as a historical record, and the current MCP specification governs present requirements.